The canvas-design skill in Anthropic's anthropics/skills repository gives Claude a short procedure for generating a visual philosophy, the aesthetic movement that a poster or artwork will later express. Claude first names the movement in 1-2 words. "Brutalist Joy", "Chromatic Silence" and "Metabolist Dreams" are the sample names offered. Claude then articulates the philosophy in 4-6 paragraphs that are concise but complete.